**Briefing: T. Rowe Price expands Claude across its investment organization**

*What was announced.* On September 10, 2026, T. Rowe Price and Anthropic announced that Claude was being expanded across T. Rowe Price's investment organization. T. Rowe Price is a global investment management firm.

*Who was using what.* At the time of the announcement, two groups inside the firm were working with Anthropic's products. Portfolio managers and analysts were using Claude and Claude Cowork for fundamental research. Developers were using Claude Code to build investment tools.

*Why the firm is doing it.* T. Rowe Price is an active manager, which means that its investment decisions rest on fundamental research it carries out itself. In that work, analysts and portfolio managers read and weigh large volumes of information and then apply their own judgment to arrive at a view. The firm's goal with Claude is to give these people more capacity for that kind of work.

*How Anthropic characterized it.* Peter Nolan, Anthropic's Head of Asset and Wealth Management, contrasted the deployment with what he described as the usual order of adoption: "Most enterprise AI deployments start with the back office. T. Rowe Price started with the people who pick the securities."

*The longer aim.* T. Rowe Price has stated an ambition to lead the investment management industry in how AI is applied in three places: investing, running the firm, and serving clients.